`axt-verify` verifies the Access Transparency log (beta) using keys compiled into each release, and it never reads a key from the Compliance API. As a result, a release that lacks the key in use fails with exit status `1`. This is what an outdated release does once a new key has replaced the ECDSA key. The failure clears after you run the release that matches the key in use.